**Spotting a wrong value in an effort setting**

During a code review, the line `output_config={"effort": "adaptive"}` in a Claude Messages API call should be flagged. The effort field expects a level describing how much work Claude puts into the response: `low`, `medium`, `high`, `xhigh` or `max`, depending on what the model supports. A corrected line would read `output_config={"effort": "medium"}`. The mistake comes from mixing up two controls. The rejected word names a thinking mode, not an amount of effort, so `adaptive` must never be passed as an `effort` value.